A developer at a furniture retailer has built a floor-plan viewer as an MCP App, which is interactive UI that an MCP server renders inside a Claude conversation. Store designers complain that the plan is cramped between chat messages, and they keep scrolling up to find it after each reply.

Claude offers two larger ways to show an MCP App when it needs more room than the conversation gives it. The side panel places the app beside the conversation, and full screen gives it the whole display. For designers who chat while looking at a plan, the side panel is the closer match.

One condition applies before the developer commits to that design: the side panel isn't available in every organization. The developer should check whether the organization has access to the side panel before building on it.